**Baseline and locked configurations in Claude Code**

Anthropic's "The enterprise guide to securing coding agents," dated November 23, 2026, describes two ways for an organization to configure Claude Code centrally beyond its defaults. A *baseline* configuration sets alternative defaults, or a starting point that individual developers can add to. A *locked* configuration fixes a set of rules that can't be changed at the developer level. Admins configure local sessions in managed settings and cloud sessions in claude.ai admin settings.

Containment of local sessions shows the difference. The sandbox isolates each shell command at the operating system level. At baseline, `sandbox.enabled` turns it on for all local sessions. The locked version forbids running without the sandbox and forbids unsandboxed retries, through `failIfUnavailable` and `allowUnsandboxedCommands: false`.

File access follows the same pattern. A baseline for local sessions lists sensitive paths as Read deny rules under `permissions.deny`. To lock reads, an admin restricts file-tool reads to the project and blocks listed paths, using `permissions.blockReadsOutsideWorkingDirectories` and `sandbox.filesystem.denyRead`.

A third case is what Claude Code may do without asking. Under the baseline, the organization supplies managed deny and ask rules, and developers add allow rules of their own. Under the locked configuration, only the admin's rules and hooks apply, and bypass mode is off. A hook is a script, HTTP endpoint or MCP tool that Claude Code runs automatically at a fixed point in a session. The three settings for this lock are `allowManagedPermissionRulesOnly`, `allowManagedHooksOnly` and `permissions.disableBypassPermissionsMode`.

The guide states that locking a setting is what turns a written policy into an enforced security control.